David Humphreys, Chairman and CEO of TAMKO Building Products, a maker of asphalt roofing shingles based in Galena, Kansas, described the division of labor in his company's AI-driven manufacturing improvements in an interview with Anthropic: "Our people made the changes. AI did the heavy lifting of figuring out what to change." He was speaking about TAMKO's polyester mat line in Columbus, Kansas, where staff optimized production settings, installed new equipment and added automated controls after AI analyzed years of process data, drawings and manuals.